Anthropic's responsibilities for an MCP tunnel in Claude Enterprise concern who can send requests, which proxy receives them, and which tunnels Claude uses. Anthropic restricts tunnel access so that it alone can send requests. It validates the customer's server certificate against the customer's certificate authority (CA) before any request goes to the proxy. It also sends Claude's requests only to tunnels that the organization owns.